# Decision guide: choosing a login restriction for Claude Code

Claude Code offers several settings that control how people sign in. The right one depends on what you want to limit.

**You want to limit the kind of account.** Use `forceLoginMethod`. It is unset by default, which leaves the choice to developers, and it can go in any settings file.

| Value | Result |
| :- | :- |
| `"claudeai"` | claude.ai sign-in |
| `"console"` | Claude Console sign-in |
| `"gateway"` | A cloud gateway in place of a first-party login, honored only from the sources that `forceLoginGatewayUrl` is read from |

**You want claude.ai logins to stay in one organization.** Set `forceLoginMethod` in managed settings together with `forceLoginOrgUUID`, the key that lists your Anthropic organization.

**You care whether the keyless Console sign-in is offered.** The two first-party values differ here. With `"claudeai"` in any settings file, Claude Code stops offering the keyless sign-in in the sessions that file applies to. With `"console"` and nothing else, a person whose login fails can still reach it.

**You want to require an Anthropic sign-in outright.** Use `enforceAnthropicSignIn`, a managed-only Boolean that is unset by default and needs Claude Code v2.1.329 or later. It requires either a claude.ai login on Anthropic's API or an Enterprise Admin Console sign-in. The second kind qualifies only under two conditions: your organization appears in `forceLoginOrgUUID` or `allowedAdminConsoleOrgUUIDs`, and `policyHelper` is left unset. Weigh one side effect before choosing this key, since it also stops Claude Desktop sessions that run on a cloud provider or gateway.